The icd10-cm-skill, part of the anthropics/healthcare repository's healthcare plugin, sets a rule for choosing among results from the ICD-10 Codes connector's `search_codes` tool. Claude is to take the first result whose description matches the clinical note's wording. A result does not match if its type, laterality or complication status contradicts the note, as with "Type 1" when the note says "type 2." In that case Claude moves to the next result or refines the query once, and it is told not to page beyond the top few results.